**Q: To save effort I planned to run setup A through all our eval tasks, then setup B, and compare both with last week's numbers for our current Claude API setup. Problem?**

That isn't a valid pass for a measured latency search. A pass runs a set of configurations (each one a mix of model, effort and thinking) over the same tasks, interleaved instead of one after another. The baseline, which is your current setup, is always among them, so last week's figures can't stand in for it. Put A, B and the baseline into one interleaved pass and compare within it.

You will also see the term "full pass". It means a pass that covers the whole eval, less any tasks that were set aside.